Every Monday, Tomasz opens Claude Code and retypes the same reminders about his game studio's build quirks, which he keeps in a scratch file on his desktop. He also wants to try Claude Opus 4.6, but a colleague's older installation doesn't seem to offer it.

Both wishes trace back to one release. Claude Code 2.1.32, dated February 5, 2026, made Claude Opus 4.6 available. The same version changed Claude Code so that Claude automatically records memories as it works and recalls them, rather than relying only on the user to repeat context.

Tomasz and his colleague can each run `claude --version`. A version number of 2.1.32 or higher means the installation is at or past the release that brought Opus 4.6 and automatic memory recording and recall to Claude Code.